**Worked example: approving a deletion through MCP elicitation in the Claude Code terminal**

This example follows a hypothetical developer working in the Claude Code terminal with a Model Context Protocol (MCP) server that supports elicitation. Elicitation is the feature that lets such a server halt in the middle of a call, ask the user for input with a form or a link, and then continue from the same place.

1. A call to the MCP server begins, and one of its steps involves deleting data.
2. Before that step, the server pauses the call and sends an elicitation request. In this case it chooses a form, although it could send a link instead.
3. The request shows up in the terminal on its own. In Claude Code, these requests appear when a server sends them.
4. The developer reads the form and responds. Anthropic's changelog entry on elicitation illustrates this moment with a Claude Code terminal showing a filled form and two options, Accept and Decline. For guidance on how to answer, Anthropic points to the elicitation request docs.
5. With the developer's sign-off given, the server picks up where it left off.

Deleting data is one of two steps that Anthropic names as examples of what elicitation lets a user sign off on. The other is a payment. In both cases the approval happens while the server's call is paused, partway through the work.